**SIGKILL hit a worker on our shared, always-on host. Next session on that memory store is in an hour. Anything to do first?**

One thing: remove the leftover store directory under `/mnt/memory/` before that session attaches the store. A killed Claude Managed Agents (beta) self-hosted worker runs no teardown, so the directory stayed behind, and any memory edits that had not synced are lost. Confirm first that no worker still runs a session using that path.

This chore applies to long-lived hosts such as yours. A sandbox that serves a single session and is then discarded needs no cleanup.